**Q: Warranty vs. grant vs. indemnity: what gaps does claude-for-legal's IP clause review look for?**

The `/ip-clause-review` skill in Anthropic's claude-for-legal repository (ip-legal plugin) checks two links in that chain. First, the warranties should cover everything the license grant covers. Its example is a non-infringement warranty limited to patents inside a license that also covers copyrights and trade secrets, which according to the skill leaves gaps. Second, the indemnity should cover what the warranty promises. In the skill's words, a warranty without indemnity is "a promise without a remedy." Both checks belong to Step 4, where Claude is told to read the IP clauses against one another.